Before each standup, Gareth, a project coordinator, scrolls through yesterday's commits and open issues and types up a recap. The Claude Code GitHub Action can produce it on a schedule:

```yaml
name: Daily report
on:
  schedule:
    - cron: "0 9 * * *"
  workflow_dispatch:
jobs:
  report:
    runs-on: ubuntu-latest
    permissions:
      contents: read
      issues: read
      id-token: write
    steps:
      - uses: anthropics/claude-code-action@v1
        with:
          anthropic_api_key: ${{ secrets.ANTHROPIC_API_KEY }}
          prompt: "Generate a summary of yesterday's commits and open issues"
          claude_args: |
            --allowedTools "mcp__github__list_commits,mcp__github__list_issues"
```

The cron trigger fires at 9:00 UTC and the action runs the `prompt`. The optional `workflow_dispatch` trigger lets Gareth start it manually from the Actions tab. The `--allowedTools` argument gives the job tools for listing commits and issues.

Gareth should not wait for a comment to appear. A scheduled run doesn't post a comment on its own, so he reads the recap in that run's log.